**Q: What does the bucket policy from the EFS setup file enforce? I need to summarize it for a change review.**

It does four things. For customer-owned storage in Enterprise Frontier Safeguards (EFS, in beta) on Amazon S3, the bucket policy:

* denies permanent deletes of object versions under `slab/`,
* refuses requests that don't use TLS,
* lets Amazon S3 deliver the S3 Inventory reports, and
* refuses every IAM role whose name starts with `anthropic-efs-`, except the roles of that setup.

The last rule affects your own naming. Keep `anthropic-efs-` out of the names and paths of your own IAM roles, because the policy refuses those roles. That includes the role that deploys the setup file.